**Who actually executes a tool call in Claude Managed Agents? I assumed Anthropic runs everything.**

Anthropic runs much of it, but not all. Claude Managed Agents has three kinds of tools, and the dividing line is who runs them:

- **Prebuilt Claude Agent tools** (`agent_toolset_20260401`) cover file operations, bash, web search and more. Anthropic runs them on the session's container in `cloud` environments. In `self_hosted` environments your worker runs the file and bash tools, while `web_search` and `web_fetch` always run on Anthropic's servers.
- **MCP tools** (`mcp_toolset`) are capabilities exposed by connected MCP servers, and Anthropic's orchestration layer runs them.
- **Custom tools** belong to you: your own application handles each call and returns the result.